Advisor threads in Claude Managed Agents (beta) are exempt from the 25-child-thread limit of a session. An advisor thread is the platform-spawned thread, named `anthropic.advisor`, in which an advisor model handles one consultation from the primary thread and which terminates itself when done. Because of the exemption, these threads do not count toward the 25.